Interactive use of Claude Code depends on where `claude` is launched. Windows Terminal, the PowerShell console and an IDE's integrated terminal count as real terminals and let the interactive UI start. PowerShell ISE and some IDE output panes don't, so `claude` falls into the non-interactive mode that needs a prompt. Moving to a real terminal avoids the resulting failure, `Error: Input must be provided either through stdin or as a prompt argument when using --print`.